# Code review: a permission prompt tool that Claude Code can't read

**Context.** A Python MCP tool, built with `FastMCP` from `mcp.server`, is passed to Claude Code with `--permission-prompt-tool` to allow or deny tool calls. Approved calls aren't running, and this error appears:

```text
Permission prompt tool returned an invalid result. Expected a single text block param with type="text" and a string text value.
```

Claude Code couldn't read the answer, and in that case the waiting call doesn't run, even when the answer approved it.

**Comment 1: response shape.** Return a single text block. Its text should be one of these:

```text
{"behavior": "allow"}
{"behavior": "deny", "message": "<reason>"}
```

Add `updatedInput` to the `allow` object when the input should change. On v2.1.86 through v2.1.206, an `allow` had to carry `"updatedInput": {}` to keep the input.

**Comment 2: extra structured output.** The response also contains `structuredContent`, which the author never wrote. An MCP SDK may add that field itself, and this tool must not return it. Register the tool with `structured_output=False`, which applies to both `FastMCP` and `MCPServer` from `mcp.server`. After a move to `FastMCP` from the `fastmcp` package, the setting would be `output_schema=None` with a string return value. In the MCP TypeScript SDK, the tool would be registered without `outputSchema`.

**Comment 3: echoing the input.** The tool copies the whole input into `updatedInput` on approval and into `message` on denial. If the error shows up only for inputs of roughly 40 KB or more, remove both copies. Should the tool need to modify an input of that size, raise the prompt tool's output limit.